**Troubleshooting: common snags when starting Claude 101**

Claude 101 is Anthropic's course on Claude Academy for learning to collaborate with the Claude AI assistant. The entries below cover problems that a new learner may meet.

**Symptom: you can't work with Claude on the lesson page.**
Check whether you are signed in. The course lets learners work with Claude right on the page from the first lesson onward, and that depends on being signed in.

**Symptom: you open Claude and don't know what to type.**
The empty box accepts almost anything, which is what makes starting hard. Decide what you want to accomplish before you write, because the box is easier to fill when you already have a goal. Claude 101 is intended to help with this question, and it treats collaboration with Claude as something a person can learn.

**Symptom: unfamiliar words keep coming up.**
People new to Claude often hear about connectors, artifacts, projects and skills without knowing what they mean. Explaining what these are and what they do is one of the things the course is designed to help with.

**Symptom: the material feels too fast, or you want to go faster.**
Set your own speed. You are free to take the whole course in a single sitting. You are equally free to pause on an idea until it sinks in, apply it to your own work, ask Claude about it, and continue only when you are ready.